**Verifiable intermediate outputs: where they belong**

Verifiable intermediate outputs are files, such as a structured plan, that Claude creates during an Agent Skill's workflow so that a script can validate them before execution. The approach is also called plan-validate-execute. It is recommended for four kinds of work:

- batch operations
- destructive changes
- complex validation rules
- high-stakes operations

A Skill that updates 50 PDF form fields in one run is an example of a batch operation that fits the pattern.